A wine-pairing assistant asks Claude in its prompt to "explain your reasoning first," then cuts the reply in two with a regular expression so that sommeliers can see how a pairing was chosen.

Claude API thinking with `display: "summarized"` keeps that material separate. In a stream, a summary of Claude's thinking arrives in deltas of type `thinking_delta`, distinct from the answer's `text_delta` events:

```json
{
  "type": "content_block_delta",
  "index": 0,
  "delta": {
    "type": "thinking_delta",
    "thinking": "Let me solve this step by step..."
  }
}
```

The assistant can send each `thinking` string to its reasoning view. Timing depends on the model. Claude Opus 5.6 and Claude Sonnet 5.6 do not stream summaries while they think. On those two models, a block's summary arrives after its thinking has ended, and a block may get no summary, so the view needs a sensible empty state.